# Design note: location metadata and the time zone in Claude Desktop on 3P

**What is shared.** Claude Desktop on third-party platforms (3P) tells Claude each user's time zone. The purpose is practical: with the time zone, Claude can work with the user's dates and times. The app doesn't tell Claude the user's city or region, and that holds whether the **Location metadata** switch is on or off.

**Two levels of control.** From Claude Desktop 20.10192.0 onward, the time zone can be withheld.

- A single user turns off the **Location metadata** switch in **Settings > Privacy**.
- An administrator sets `locationMetadataEnabled` to `false` for everyone. Users then find the switch off and are unable to turn it on. Devices need the update before the key is deployed, because an earlier version doesn't recognize it.

```json
{
  "locationMetadataEnabled": false
}
```

**Limits of the control.** The switch governs what the app tells Claude, and two cases fall outside it.

1. Code sessions on an SSH host that the user started before the change are an exception. In those sessions, Claude Desktop still tells Claude the time zone.
2. In a task (a conversation in the Claude tab in which Claude has more tools than in a chat) or a Code session that runs on the user's computer, Claude can still work out the time zone from the clock of that computer.